Re-ranking search results with Claude, which means sending retrieved documents to the model for reordering, adds latency and cost because each search includes an extra LLM call. The Claude Academy course on Claude with Google Cloud's Vertex AI concludes that for many applications the accuracy improvement justifies both. The case is especially strong when precise retrieval is critical for the use case. The claim covers many applications rather than all of them.